# Briefing: the Dx Xaf plugin in the Claude marketplace

**What it is.** Dx Xaf is a plugin listed in the Claude marketplace for work with DevExpress XAF, the eXpressApp Framework. It supplies skills for that framework, and its listing says they apply to both EF Core and XPO.

**Subjects covered.** The listing describes the plugin's skills as spanning eleven areas of XAF development: business model, business logic, controllers, views, editors, filtering, appearance, validation, security, reports, and performance.

**Outside connection.** Alongside its skills, Dx Xaf includes a component called Dxdocs. Dxdocs connects to `api.devexpress.com`.

**Named skills.** The skills shown under the listing's "What's included" heading share the prefix `devexpress-xaf-`. They include:

- `devexpress-xaf-appearance`
- `devexpress-xaf-application-model`
- `devexpress-xaf-business-logic`
- `devexpress-xaf-business-logic-xpo`
- `devexpress-xaf-business-model`
- `devexpress-xaf-controllers`

**Reading the names.** Several names repeat a subject from the plugin's description: appearance, business logic, business model and controllers each have a skill with a matching suffix. Two pairs are easy to confuse. `devexpress-xaf-application-model` and `devexpress-xaf-business-model` both end in "model" but are separate skills. `devexpress-xaf-business-logic` and `devexpress-xaf-business-logic-xpo` differ only by the `-xpo` ending, which marks the second as specific to XPO.

**Getting it.** The marketplace page for Dx Xaf has an "Add to Claude" link, which opens in a new tab.